# Worked example: an unrecognized default model without `behavesAs`

An administrator of Claude Desktop on third-party (3P) lists a routing alias whose ID names no specific Claude model:

```json
{
  "inferenceModels": [
    { "name": "acme-claude-large", "maxEffort": "xhigh" }
  ],
  "defaultModelEffort": "medium"
}
```

As the first entry, the alias is the default model. `maxEffort` is its effort cap. `defaultModelEffort` sets where the default model starts in place of its recommended level and leaves other models at theirs; a level that the default model doesn't offer, or one above its cap, falls to the nearest lower level that it offers.

Claude Desktop can't identify the alias, so the picker has no **Effort** control for it and users can't change the level. What the two keys do depends on provider and version.

**Amazon Bedrock or Google Cloud's Agent Platform, before 20.24353.0.** The app might send no effort level for the model. In that case both keys have no effect.

**Any other provider, or any provider on 20.24353.0 or later.** Conversations and sessions never exceed `xhigh`, and new ones start at `medium`.

**The second case again, with `defaultModelEffort` removed.** Before 20.24353.0, new work starts at the cap, `xhigh`. From 20.24353.0 on, it starts at High, because the cap is higher than that.

To get the **Effort** control, and to make both keys apply on Amazon Bedrock and Agent Platform before 20.24353.0, set `behavesAs` on the entry to the ID of the Claude model that the alias routes to. The in-app configuration window calls this field **Claude model behind this ID**. It requires Claude Desktop 4.29.0 or later.